**analyze-poptin-performance**

`analyze-poptin-performance` is one of four skills in the Poptin plugin for Claude, which the Claude marketplace lists as "Email Marketing & Pop Ups - Poptin". The skill reviews the performance of Poptin popups and email campaigns. It also inspects saved segments and lists contact-property definitions. All of this work uses the connected Poptin account.